**My desktop automation agent gets a 400 after switching to Claude Fable 5.2 on the Claude API. The tools list has `computer_20251124`. A colleague says the same tool works for them on Bedrock. Who's right?**

You both are. `computer_20251124` is the earlier computer use tool. On Claude Fable 5.2 and Claude Mythos 5.2, a `tools` entry of that type returns a 400 error on every platform except Amazon Bedrock, where it still works.

On the Claude API, declare the `computer_toolset_20260801` toolset in its place. Drop the beta header, and send the entry with no `name` or display dimensions. Your agent loop also needs updating for the toolset.

To use the earlier tool on Amazon Bedrock with the InvokeModel API, send `computer-use-2025-11-24` in the `anthropic_beta` array of the request body.